The Enterprise tier of Anthropic's guide "Zero Trust for AI Agents," the level most organizations with significant deployments should target, specifies certificate-based authentication with full lifecycle management for agent identity verification. An organization at this tier issues X.509 certificates to each agent and requires certificate presentation for all service connections. It also implements certificate lifecycle management, including rotation and revocation.